**Q: I've run webhook pipelines before, and the hard parts are refresh races, retries and missed events. Does the Zoom plugin's "Meeting Details with Event Subscription" guide deal with those, or is it covered somewhere else?**

It names those concerns and sends you elsewhere for them. The guide, part of the partner-built Zoom plugin in `anthropics/knowledge-work-plugins`, calls token refresh locks, retries, queue-based webhook handling, and circuit-breaker and reconciliation fallbacks "implementation-heavy orchestration patterns". It points to three reference files in the plugin, with paths given relative to the guide:

- `../references/automatic-skill-chaining-rest-webhooks.md`
- `../references/meeting-webhooks-oauth-refresh-orchestration.md`
- `../references/distributed-meeting-fallback-architecture.md`

The use-case guide itself covers the core pattern: fetch the meeting through the Zoom REST API, then receive its events through webhooks.